# Review Note: Three Checks on a Year-End Appeal in Claude Cowork

This note reviews how Claude handles a nonprofit's fundraising appeal in "Plan a year-end campaign with Claude," a Claude Academy marketing tutorial for nonprofits that uses Claude Cowork. An appeal is the message that asks supporters for donations. In the tutorial's example, Claude makes three checks on it, one ahead of the drafting and two ahead of the sending.

**Check one: permission to tell the story.** The appeal features a story about a parent. Claude first checks that this parent agreed to have the story shared. The draft follows that check, and Claude writes it in the organization's own voice.

**Check two: the tax wording.** Some of the language in the appeal concerns tax. Claude flags that wording before the appeal goes out, and the person who should confirm it is an accountant.

**Check three: an impact number.** An impact number is a figure about what the organization has achieved. For one such number, Claude cannot find a source, and it says so to the user while the appeal is still unsent.

| Item | What Claude does in the example | When |
|---|---|---|
| Parent's story | Checks that the parent agreed to share it | Before drafting |
| Tax wording | Flags it for an accountant to confirm | Before sending |
| One impact number | Reports finding no source for it | Before sending |